The `compact_20260112` edit stays on your requests even when a running async tool call forces you off a Claude API message thread. If the thread compacts (threshold compaction, beta) while a call is running, don't create a new thread. Send the full conversation without `thread`, earlier messages first and the `compaction` block after them. A thread started from the block keeps no record of running calls and can't accept their later results, even with their turns added after the block. Return to a thread from a later block that has a summary and no running call.